`widgets` became a reserved MCP server name in Claude Code 2.1.285, in cloud sessions and on self-hosted runners. A user's own server under that name no longer loads there, and neither does one with a close spelling such as `widgets_`. Such a server has to be renamed.